To finish cut-off answers, the developer of a recipe-planning assistant sends the partial reply back as the final message and expects the model to pick up where it stopped. With `claude-sonnet-4-6`, the request is rejected.

In the Claude Messages API, re-sending an assistant turn truncated by `max_tokens` as the last message counts as a prefill, meaning the request ends with assistant content for the model to carry on from. Claude 4.6 and later models reject prefills. This comes up in agent loops such as those for the beta advisor tool, which append every response to `messages`.

Two approaches work. The developer can remove the truncated turn from `messages` and retry with a higher `max_tokens`. Alternatively, if the truncated turn has no `tool_use` block, it can stay, followed by a new user message that continues the response, as in Python:

```python
messages.append({"role": "user", "content": "Continue from where you stopped."})
```